**Q: My homemade Claude widget on Android needs a tweak, and yesterday it wouldn't load at all. Where do I edit it?**

You change it by telling Claude what you want, in either of two places. One is the chat where you made the widget. The other is the "Tell Claude what to change" box on the widget's page. Open that page by tapping the widget anywhere outside its buttons, or by tapping it in Artifacts in the Claude app.

For the loading problem, look for "Fix with Claude." That option may appear when a widget can't load or when a new version can't be installed. This applies to custom home screen widgets in Claude for Android, in beta on the Pro, Max, and Ultra plans.